Three to five sections is the size of the outline Claude should propose to a writer who is unsure how to divide up a document. The suggestions draw on the kind of document and its template, and Claude follows them by checking whether the user accepts the structure or wants changes. The instruction applies only when the user doesn't know what sections they need, and it appears in Stage 2 of the doc-coauthoring skill in Anthropic's anthropics/skills repository.